# Support reply: "Our thinking deltas are blank on Claude Opus 5.6"

**The report.** A developer streams Messages API responses with thinking from `claude-opus-5-6`. The log shows a thinking block with a `thinking_delta` whose `thinking` string is empty, then a signature, then the end of the block. The developer suspects lost data.

**The reply.** What you logged is expected behavior. A streamed thinking block delivers the text of its `thinking` field through `thinking_delta` events. Just before `content_block_stop`, a `signature_delta` event carries the signature that the API uses to verify the block's integrity:

```sse
event: content_block_delta
data: {"type": "content_block_delta", "index": 0, "delta": {"type": "signature_delta", "signature": "EqQBCgIYAhIM1gbcDa9GJwZA2b3hGgxBdjrkzLoky3dl1pkiMOYds..."}}
```

How much text those thinking deltas hold depends on the thinking display setting. Its values are `"omitted"`, `"summarized"`, `"updates"` (beta) and `"titles"` (beta). On Claude 4.7 and later models, which include Claude Opus 5.6, and on Claude Mythos Preview, the default is `"omitted"`, meaning no text. With `"omitted"` or `"updates"`, a thinking block that holds reasoning still streams at least one empty `thinking_delta` ahead of its signature, which matches your log.

To show users readable reasoning, choose `"summarized"`. The deltas then carry a summary of Claude's reasoning. Two points affect your interface:

- Timing varies by model. The summary either streams while Claude thinks or arrives after the reasoning ends.
- Empty deltas can still occur, because a block that has text can also start with them. Don't conclude from the first empty delta that the block will stay blank.